The pair `managed-agents-2026-04-01` and `agent-memory-2026-07-22` cannot appear together on a memory store request in Claude Managed Agents (beta); the combination returns a 400 error. Memory store endpoints expect only `agent-memory-2026-07-22`, which the Anthropic SDK already sets on `client.beta.memory_stores.*`. The rule applies to memory store calls. Attaching a memory store to a session is a session call and still uses `managed-agents-2026-04-01`.